A grocery chain's developer has copied configuration to a second machine that will connect Claude to the store pricing tools. The machine still lacks its own credential, and he doesn't know who hands one out or where it goes.

An added Docker Compose host on an MCP tunnel in Claude Enterprise needs a connect token named for that host. He asks an Owner (Owner or Primary Owner) for it. From the deployment directory, he stores it in `data/connect-token` with mode `0400` and owner and group `65532`:

```bash
(
  sudo -v && printf 'Connect token: ' && read -rs TOKEN; echo
  [ -n "$TOKEN" ] && printf %s "$TOKEN" |
    sudo install -m 0400 -o 65532 -g 65532 /dev/stdin data/connect-token &&
    sudo ls -l data/connect-token
)
```

The command prompts for the token, writes the file and lists it. A successful listing shows the current time and a size above zero.